`inline_agents` appears twice under `multiagent.multiagent_20261001` in the `anthropic_beta_agent` resource of the Anthropic Terraform provider: once in `subagents.enabled`, for session threads, and once in `workflows.enabled`, for a workflow run's plan. In both places it is set through an optional nested attribute, `disabled` or `enabled`. Neither has any fields, so each is written as an empty block.

```terraform
multiagent = {
  multiagent_20261001 = {
    subagents = { enabled = { inline_agents = { disabled = {} } } }
    workflows = { enabled = { inline_agents = { enabled = {} } } }
  }
}
```